Why would a project file from November be unsearchable when one from late December shows up at once? A developer of a laundromat machine-reservation app runs into exactly this while hunting for a payment-retry spec. His company added its own key to Claude Enterprise in October 2026.

The dividing line is December 10, 2026. For an organization that added its customer-managed encryption key (CMEK) before that date, content added between key setup and December 10, 2026 might be missing from search until it's next updated. The November spec falls inside that window, and the late-December file falls outside it.

He updates the spec, which gets it indexed under the company's key. An organization that adds its key on or after that date has no such window, although content added on the day the key is added might still be missing until its next update.